`ANTHROPIC_WEBHOOK_SIGNING_KEY` verifies incoming webhook payloads in a self-hosted Claude Managed Agents (beta) deployment. You set it yourself, and its place is the webhook handler host. A different variable, `ANTHROPIC_BASE_URL`, belongs on the worker host, the machine that serves the environment's queue. That one is optional and overrides the default API endpoint when present.